Zingage builds Claude-powered AI agents for home care agencies, and its goal is a connected system that covers the full lifecycle of care delivery. Anthropic's case study defines that lifecycle by its two ends: it begins at the moment a caregiver applies and finishes at the moment a shift is billed. This is the aim behind the company's expansion beyond care coordination.